**Windows automation with vision optional**

Reduced complexity and shorter setup time are the benefits that one Claude marketplace listing attributes to working with any large language model (LLM). By that listing's account, vision is optional, and the project depends neither on traditional computer vision techniques nor on fine-tuned models. These claims describe Windows-MCP, an open-source MCP server that lets AI agents interact with the Windows operating system.